**Repeat the switch: the last Docker Compose recovery step**

**Repeat the switch** ends the recovery from a failed second tunnel client on a Docker Compose MCP tunnel install in Claude Enterprise. It applies once the cause of the failure has been corrected. You begin the connect token switch again at its first step, **Store the new token**, which writes `data/connect-token`. The remaining steps follow as before: start a second tunnel client, then stop the old one once the new one logs `relay authenticated`.